**A vendor's install script hangs on download**

Ravi's `CLAUDE.md` tells Claude to fetch a tool by running the vendor's install script. The same steps work on his laptop, but when Claude tries them from the team's Slack channel, the download from the vendor's site fails.

Claude Tag sessions run in an isolated sandbox, and downloads from other hosts can be blocked at its egress boundary, the limit on outbound network traffic. Package managers such as `apt`, `pip`, `npm`, and `dotnet` do reach their default registries from the sandbox.

The preferred fix is to install the tool with the standard package manager and its default registry rather than a vendor script or a third-party package source. If Ravi's tool really must come from the vendor's host, an Owner or a Claude Tag admin can allow that additional host by adding a domain entry on a bundle.